A novelist using a manuscript-editing app says, "Use the second version you just gave me." If the long session has been summarized at that moment, a paraphrase of the last exchange won't do. The app's developer needs those latest messages to survive exactly as written.

Threshold compaction, a beta feature of the Claude Messages API that summarizes older context at a token trigger, supports this through a pause. Set `"pause_after_compaction": True` in the `compact_20260112` edit, then reinsert the recent turns after the `compaction` block, which is the block that carries the summary. In the Python SDK:

```python
response = client.beta.messages.create(
    betas=["compact-2026-01-12"],
    model="claude-opus-5-6",
    max_tokens=16000,
    messages=messages,
    context_management={
        "edits": [
            {
                "type": "compact_20260112",
                "trigger": {"type": "input_tokens", "value": 100000},
                "pause_after_compaction": True,
            }
        ]
    },
)
```

When a `compaction` block with a summary comes back, the app places the kept turns behind it and sends a follow-up request for the reply.